A production planner has been handed the job of getting a new tool configured. She has a pile of plant documents and little appetite for a long questionnaire that repeats what they already say.

In the Claude for Manufacturing plugin from Anthropic, setup is handled by a skill named `onboarding`, which starts when she says "set us up". It asks which ERP, CAD, maintenance and document systems the plant uses and tests the four systems the plugin works with: Microsoft 365, Oracle NetSuite, Infor M3 and Autodesk Fusion. It takes whatever documents she has to hand, so that it asks only what they don't answer. It also learns the plant's exports, shift pattern and vocabulary.

At the end she gets a list of anything still missing, the skills that those gaps limit, and the options for connecting every other system she named.